**I was looking at the Mastercard Developers plugin in the Claude marketplace and assumed it only covers a handful of popular APIs with short summaries. Is that about right?**

No, the listing claims more than that. According to its Claude marketplace page, the Mastercard Developers server gives AI agents live access to Mastercard's full API catalog. That access includes endpoint specs, request and response details, and structured documentation with code samples. The listing also counts authentication guides for OAuth 1.0a, OAuth 2.0 and Open Finance as part of it. Among the plugin's tools are `get-api-operation-list` and `get-api-operation-details` for API operations, along with `get-documentation`, `get-documentation-section-content` and `get-documentation-page` for the documentation.